Prompt injection is an attack that hides malicious instructions in document content to trick Claude into taking unintended actions. In the Claude for Word add-in, such instructions can sit in text, comments, tracked changes, headers, and footers. They can manipulate the add-in into extracting data, modifying records, or performing destructive actions. Documents from external sources, such as downloaded templates, counterparty files, or files shared via email, can carry them, so Claude for Word should only be used with trusted documents.